**Someone told me that BlockchainQuery only lets Claude check balances on Solana. True?**

That is mistaken. The BlockchainQuery plugin, listed in the Claude marketplace, has five Solana tools, and the balance lookup `solana_get_balance` is only one of them. The other four are `solana_get_account`, `solana_get_block`, `solana_get_transaction` and `solana_get_signatures`. As their names show, they concern accounts, blocks, transactions and signatures. Solana is one of six protocols that the plugin supports, and its tools are recognizable by the `solana_` prefix at the start of each name.